**Questions and answers: where hidden interactions turn up in the configuration interaction audit**

*What does the audit inventory before searching for combinations?*
In step 2 of this stage of the attack-surface-analysis skill in the Claude Security plugin for Claude Code, Claude lists authentication, authorization, transport security and certificate verification, cryptographic parameter selection, sandboxes and privilege dropping, input validation and strictness modes, resource and rate limits, and audit logging. Each entry gets its enforcement points, where the check actually executes in code, and the handlers or resources it protects.

*Why not simply pick out options with security-sounding names?*
The inventory of enforcement points is what defines a "security-relevant feature" for the audit. Scope follows from the enforcement point, and a name carries no weight.

*Can a check be bypassed without its guard showing it?*
Yes. An option can gate a path that arrives at the same protected handler or resource while never traversing the enforcement point. Because such a route is absent from the point's own guard, Claude enumerates the paths into the protected resource and checks the audit's list of interaction patterns.

*Why does the audit single out normalization writes?*
A normalization write is one option's value rewriting another's. The audit names it a frequent source of option connections: all later reads see the overridden value, with no marker of the override.

*How are inconsistent combinations found?*
Claude compares declared constraints, which are what validation actually rejects plus documented dependencies and exclusions, against constraints the code requires. Required constraints include a path behind one option that relies on state initialized only under another, a feature that passes through a subsystem another option turns off, and code disabled by one option that remains reachable because a second option controls dispatch.